**Reference card: fixed limits and adjustable caps for scheduled deployments**

Some numbers around Claude Managed Agents scheduled deployments (beta, `managed-agents-2026-04-01`) are set by the platform, and one is set by the developer. A scheduled deployment starts an agent session on each firing of a cron schedule.

**Set by the platform**

| Item | Value |
|---|---|
| Scheduled deployments per organization | 1000 at most; contact Anthropic support for more |
| Firing jitter relative to `upcoming_runs_at` | Up to 15% of the interval between runs |
| Jitter floor and cap | 5 seconds and 9 minutes |

**Set by the developer: `budget`**

A deployment takes the same budget object that a session does:

```json
{"type": "limit", "max_list_cost": {"amount": "2500", "currency": "USD"}}
```

The `amount` is written as a string in cents, which makes this example $25, just as `"500"` would be $5. No currency other than `USD` is accepted. At fire time the platform copies the cap onto the new session, so each session carries its own copy and behaves exactly as other budgeted sessions do.

The rules for editing it are not the same as for a session's budget:

| Action | Result |
|---|---|
| Send `budget` on create | Accepted |
| Send `budget` on update | Accepted; the field is not create-only |
| Send `budget: null` on update | The budget is cleared |
| Send `budget` again after clearing | Accepted; clearing is reversible |

All of these edits begin to apply with the next session the schedule fires. A session already in progress holds on to the cap it was created with, and changing that cap takes an update to the session itself.